# Worked example: reading Claude Code's retries in a gateway log

An operator watches one developer's Claude Code session (v2.1.314 or later) pass through an LLM gateway, the proxy in front of the upstream provider.

**First pair of requests.** The gateway returns a `400` whose message carries `capability_rejected: beta_header:` followed by an `anthropic-beta` value that Claude Code's retry by name covers. The same request arrives once more without the value, and later requests lack it too. Most values under this retry need v2.1.314 or later.

**After `/clear`.** The value is still absent. For `context_management` and other covered values, the basic rule is omission within the same conversation, until it ends or Claude Code rebuilds its prompt, such as when the main conversation compacts. This error carried a `beta_header:` token, so new conversations on the same model also omit the value until Claude Code exits. A message opening with the API's own sentence, such as `Unexpected value(s)`, has the same wider effect.

**Second pair.** A `422` names tool search. Tool search, like advisor, has its own retry, so the retry by name doesn't apply. On v2.1.305 or later, Claude Code resends without `defer_loading` fields and `tool_reference` blocks, which it also does after a `400` or `422` whose cause it doesn't recognize. The retry succeeds, MCP tools load upfront, and the conversation keeps omitting those parts. Another such pair can appear when Claude Code next tries tool search.

**A failure that repeats.** A second developer's requests all end in a `400` naming a value that Claude Code doesn't recognize. It came from that developer's `ANTHROPIC_BETAS` variable and stays on each request until the developer deletes the entry.